A schema improvised for an agent's first five test cases often ends up being redone, which is why Anthropic advises agreeing on the test case schema with experts when collecting data. Once the format is agreed, the team should get an approved channel through which to submit cases in it. Cases handwritten by experts and tests built from historical data should both fit a single coherent test set. The recommendations come from "Don't let infrastructure slow down your agent build."